To describe a whole lesson package in one place, the `k12-lesson-plan-creation` skill (in Anthropic's anthropics/k12-teacher-skills repository) has Claude pair a content registry with a list of pages. Content registered once lives under the top-level key `shared`, while the `documents` array holds every document as free-form `sections` of `blocks`. Those two keys make up the one file called `lesson.json`, which is created in the working folder and, when the output is Word, is copied next to the documents by the render command. The skill's completed example is `references/example_lesson.json`.